The eval environment for a Claude application has to supply what each task requires: its dependencies, its fixtures and services that can be reached. A case that fails for every variant because a package is missing measures the environment and reveals nothing about the system under test. An audit of the harness should separate such accidental gaps from obstacles that the eval's author placed on purpose.